The earnings-analysis skill in Anthropic's financial-services repository follows a five-phase workflow, and its last two phases turn the analysis into a finished document. Phase 4, Report Creation, takes 2-3 hours and produces an 8-12 page DOCX report with a specific structure. Phase 5, Quality Check & Delivery, takes 30 minutes and verifies content, formatting, accuracy and timeliness before the report is delivered.